A plugin meant for one team can be given an installation setting for that team's group instead of for the entire Claude Enterprise organization. An installation setting is the Plugins API control over who can use an organization-owned plugin. To name the group, the Plugins API relies on an identifier that comes from a different part of the platform, the user management group endpoints. That identifier is the group's `rbac_group_` ID.